**Omitted, `null` and `disabled`: three different instructions**

Serializers and config templates often blur a missing field, a null field and an off value. In Claude Managed Agents (beta), `agents.update()` treats them differently. The distinction matters most for `workflows`, the member of a `multiagent_20261001` block that controls dynamic workflows (runs of many agents, started by the session's agent).

When the agent already stores that block type and the update sends it again, the two are merged level by level:

| What the update does with `workflows` | Result |
|---|---|
| Leaves the key out | The stored value stays, whether on or off |
| Sends `null` | The member and every key inside it return to their defaults, and the default is enabled |
| Sends `{"type": "disabled"}` | Workflows are off until a later update turns them on |

The `multiagent` value that switches the feature off is therefore:

```json
{
  "type": "multiagent_20261001",
  "workflows": {"type": "disabled"}
}
```

Both objects carry a `type`, which every object in the update needs.

Consider a client that writes unset fields as `null`. An unrelated edit to the block would send `workflows: null` and re-enable workflows on an agent where someone had disabled them. Have the client drop unset keys instead.

None of the three rows reaches a session that already exists. The setting is copied into a session at creation, so the effect of an update shows only in sessions created afterward.